Replicant MCP has four Gradle tools among its 14. The server, a Claude marketplace plugin for AI-assisted Android development, uses Gradle for building and testing, and each of these tool names starts with `gradle-`:

```
gradle-build
gradle-test
gradle-list
gradle-get-details
```

A developer reaches them, like the rest of the server's tools, through natural conversation with Claude.